To decide whether a setting may differ on turn two of a message thread (beta, Claude Messages API), ask two questions. Is it `system` or `tools`, or a `cache_control` attached to them? Those belong only on the create request that starts the thread. Is it among the fields fixed for the thread, for instance `tool_choice`, `model` or `thinking`? Those repeat unchanged. If both answers are no, the field is free to change each turn, as `stream`, `service_tier`, `metadata`, `max_tokens` and `stop_sequences` are. The `fallbacks` field is an edge case that this sorting does not fully cover.